Schema-defined JSON from Claude isn't limited to Opus and Sonnet. Four Mythos model IDs qualify: `claude-mythos-preview`, `claude-mythos-5`, `claude-mythos-5-1`, and `claude-mythos-5-2`. Fable has three, `claude-fable-5`, `claude-fable-5-1`, and `claude-fable-5-2`, and Haiku has two, `claude-haiku-4-5-20251001` and `claude-haiku-5-5`. The schema rules aren't identical everywhere, as Claude 5.5 and earlier models differ in some of them. Each of these nine models is supported by structured outputs.